Emergent uses Claude to onboard its new hires, according to co-founder and CEO Mukund Jha. In Anthropic's "The Claude Code guide for startups" (Michael Segner, August 20, 2026), Jha said that "on day one, a new hire bootstraps their entire dev setup by pointing Claude at the right markdown file." The file is also maintained through use: if Claude hits anything broken or out of date during the onboarding, it updates that file.